`web_fetch` in Claude Managed Agents accepts no path in its `allowed_domains` or `blocked_domains` entries. `web_search` does allow a path suffix, provided it contains no spaces and none of `?`, `#`, `$`, `,`, `|`, `^` or `!`. The search provider treats the path as a URL pattern when matching, so a plain hostname is the preferred entry.

```json
{
  "type": "web_search",
  "name": "web_search",
  "enabled": true,
  "allowed_domains": ["example.com/blog"]
}
```